Two signs suggest that standard tool use on the Claude API is a poor fit for a task. One is a long chain of tool calls made in sequence, where each call adds latency and tokens. The other is bulky intermediate output that ought to be trimmed before it reaches Claude's context window. Either sign points to programmatic tool calling (PTC), where Claude composes the calls into a script and receives only the script's final output.